**Will the long refactor survive?**

A payroll-software engineer left her phone in a taxi while a lengthy refactor was running remotely in Claude Code. The developer on security duty hesitates to log her out everywhere, unsure whether the job would be killed.

The session won't end. The Claude Enterprise Admin API's beta request `POST /v1/organizations/users/{user_id}/sign_out` leaves Claude Code cloud sessions running, both on Anthropic's infrastructure and in the organization's self-hosted environments. There is a risk, though: work that is in progress when the request is sent, or that starts soon after, can fail even though the session continues. She should review the results once she signs in again.

Her routines that run on a schedule or on GitHub events also keep starting new sessions. The **Sign out everywhere** action on the Members page in claude.ai leaves these running too, so neither method is a way to stop remote work.